`response.StopReason` is how the Claude API C# SDK exposes the wire field `stop_reason`, and `response.Usage.OutputTokens` does the same for `output_tokens`. A wire field is the snake_case name in the API's wire format, and the C# property is its PascalCase equivalent. These properties can be typed directly and confirmed by compiling. Grepping `strings` output of `Anthropic.dll` for the snake_case form will not surface it, since such names are stored differently in the DLL.

```csharp
Console.WriteLine(response.StopReason);
Console.WriteLine(response.Usage.OutputTokens);
```